**I'm new here. I already have projects on claude.ai, and now Cowork has "Projects" too. Same thing in two places?**

The name is shared, but they are two different things, stored separately. A Cowork project groups local folders, standing instructions, links and memory for Cowork sessions. It lives only on your computer, it can hold local folders, and it can't be shared with teammates. A claude.ai project lives in your Claude account, holds no local folders, and can be shared with teammates on Team and Enterprise plans. If Claude needs to read and write files in a folder on your machine, choose a Cowork project. If colleagues need access to the project, choose a claude.ai project on a Team or Enterprise plan.